A property manager complains to Luis, the developer behind her tenant-report tool, that reports take too long to appear. Luis traces the wait and finds that each report triggers dozens of tool calls, and after each one the application has to call the model again before anything else happens.

The delay comes from those repeated passes through the model, which is what Programmatic Tool Calling (PTC) on the Claude API removes. Under PTC, Claude writes code that invokes the tools from within the Code Execution environment, so the individual calls do not each travel back through the model. This substantially reduces end-to-end latency for tasks that involve multiple tool calls, and Luis's reports are such a task. The Claude Cookbook's PTC tutorial from November 24, 2025 shows the approach in Python using `claude-sonnet-4-6`.